`state-policy/CRAWL.md` is a file in the fraud-detection skill of Anthropic's healthcare plugin, kept in the GitHub repository anthropics/healthcare. It holds the loop instructions for a state Medicaid policy crawl that is called from `/loop` and is self-paced. Each pass of the loop is called a tick. During a tick, Claude discovers one state's Medicaid provider-policy index, scrapes the links to that state's policy PDFs in Chrome, writes a `<state>.json` file and flips the state's row in the checklist.